An administrator of a self-hosted Claude Managed Agents server may find that a scheduled deployment saved without complaint, yet every timed run is refused. One cause is a dependency on someone else's subagent, skill, or memory store. The credential used at creation decides what runs can reach, and a personal sign-in gives them only the default access of the `user` role under that person's name, regardless of the person's administrator status.